**A client asks what share of the bill was project work**

A cost code's total in a report with chat and session tags blends projects, chats and sessions. To isolate the project portion, an eligible Claude Enterprise organization sums only that code's rows that carry a project ID. Those rows appear once the beta Usage and Cost Analytics API request, after a check of the `tags.claude_apps` grouping limits, is grouped by the tag and also by `claude_project_id`, as in this Python SDK argument:

```python
group_by=["tags.claude_apps[cost_code]", "claude_project_id"]
```